**Why a reconciliation dashboard holds no credentials**

Credentials are unnecessary in the browser when the party that changes data is already signed in elsewhere. In the TRES Finance plugin for Claude Code, Claude holds an authenticated MCP session and carries out all mutations itself. The user's part is to copy a prompt from an HTML page and paste it into the Claude chat. Because of this split, the page only displays information and sends no HTTP requests at all. The page built this way is the "Reconciliation Gaps" dashboard of the tres-recon-gaps skill.